Order matters when wiring tools into an agent on self-hosted Claude Managed Agents. First allow the Model Context Protocol (MCP) server's host in the settings file, next apply that change, and only then save an agent that points to the server. The URL you supply must be an HTTPS one unless its host is a loopback address, and you attach it to the agent through the MCP connector.